Picture a customer who is ready to use Claude's most capable models through your product until their security team raises storage and review of safety data. You can tell them that the bucket may be yours or theirs, provided they are eligible and the model is a supported one. Anthropic must approve your company first, and your agreement with Anthropic (for example the Commercial Terms of Service and the Service Specific Terms) governs the arrangement. The feature, in beta for customer use, is Enterprise Frontier Safeguards (EFS).